**Q: I've shipped "Are you sure?" with OK and Cancel buttons for years. Anthropic's ux-copy skill treats that as fine for a delete dialog, doesn't it?**

It doesn't. The ux-copy skill in Anthropic's Design plugin (GitHub repository anthropics/knowledge-work-plugins) cites both of those choices as wording to replace, and it gives three rules for confirmation dialogs.

First, make the action clear: "Delete 3 files?" instead of "Are you sure?". Second, describe the consequences, for example "This can't be undone". Third, label the buttons with the action itself, so "Delete files" / "Keep files" replaces "OK" / "Cancel".

Put together, a delete dialog following these rules would ask "Delete 3 files?", state "This can't be undone", and offer "Delete files" and "Keep files" as its buttons.